Reviewing a junior colleague's Zoom bot, Camille notices that it can hang forever while signing in or entering a call, and that it has no way to notice new meetings when Zoom's event notifications are not set up. She asks what sensible starting numbers would be.

The `BotConfig` struct in the Meeting SDK Bot (Linux) guide, from the partner-built Zoom plugin for Claude, supplies defaults in milliseconds:

```cpp
int schedule_poll_interval_ms = 30000; // Poll every 30s (default: 30s)
int auth_timeout_ms = 10000;          // SDK auth timeout (default: 10s)
int join_timeout_ms = 30000;          // Single join attempt timeout (default: 30s)
```

SDK authentication times out after 10 seconds. A single join attempt times out after 30 seconds; other fields set how many attempts are made and how far apart. The 30-second polling of the meeting schedule applies if a webhook is unavailable.